A music-theory coaching app stores one boolean per model in its config: whether Claude can auto-summarize a long lesson history. It deploys to both kinds of Microsoft Foundry hosting, and the developer marks Claude Sonnet 4.6 and Claude Opus 5.6 as true everywhere.

One flag per model is too coarse. The capability is threshold compaction (beta, Messages API), which summarizes older context when a token threshold is reached, and its model support depends on the Foundry variant. Claude Opus 5.6, Claude Opus 4.7, Claude Opus 4.6 and Claude Sonnet 4.6 are listed on Microsoft Foundry (hosted on Anthropic) but not on Microsoft Foundry (hosted on Azure).

The config should key on model and hosting variant together, adding the `compact_20260112` edit only for listed pairs. Claude Opus 5.5 and Claude Sonnet 5.5, for example, appear on both variants.